An engineer at a logistics software firm wraps every outbound HTTP call in a shared helper that retries with backoff. She is about to route the renewal of customers' Claude tokens through it too.

That helper is the wrong tool for Linked billing, the Claude Platform OAuth beta feature that gives each customer a credential billing only them. A refresh replaces the refresh token, and if the replaced token arrives again after 30 seconds, the connection ends and the customer shows as **Unlinked**. Anthropic's Python refresh sample therefore adds no automatic retries. It uses `httpx2`, which comes with the Anthropic SDK, with short timeouts:

```python
import httpx2

TOKEN_URL = "https://auth.claude.com/v1/oauth/token"
response = httpx2.post(TOKEN_URL, json=request, timeout=httpx2.Timeout(10, connect=2))
```

`request` is the refresh body. The call waits up to 2 seconds to connect and 10 seconds for an answer. The only resend is one explicit attempt within 4 seconds of a lost first request.